**Q: I heard something about Trusted Devices for Claude Code. What is it, and who gets it?**

Trusted Devices is a beta feature that Anthropic announced on June 25, 2026. It lets admins on Team and Enterprise plans require a verified device for Remote Control in Claude Code. Remote Control is the way members view or steer local Claude Code sessions remotely, and Trusted Devices adds a device verification requirement in front of that access. The account types listed for the feature are Team and Enterprise. An Owner of the organization turns the requirement on through a setting called Require trusted devices.